An agent for a birdwatching app is supposed to read sighting pages from two regional society websites. Both web tools are switched on, yet it gets no pages and no search results, even for addresses that load in any browser.

The place to look in Claude Managed Agents is the environment, the config for the sandbox. Under `limited` networking, `web_search` and `web_fetch` are restricted to the hosts in `allowed_hosts`. When that list names no hosts, the tools return no page or search result, even with `enabled: true` set on them.

Adding the two society sites to the environment's `allowed_hosts` fixes it. Listing a host there also opens it to the sandbox. Since the sites are known in advance, they should go in each web tool's `allowed_domains` setting as well.